Some OpenTelemetry collectors take traces on a path other than `/v1/traces`. For these, the Anthropic Terraform provider accepts a full URL of up to 2,048 characters, which the API uses as written with nothing appended. Any path works, but the scheme, host and port must match the destination's base `endpoint_url`. That argument's other rules still hold, such as `https`, a hostname instead of an IP address, and no query string. The setting is `traces.endpoint_url` on `anthropic_beta_telemetry_destination`.

```terraform
resource "anthropic_beta_telemetry_destination" "example_beta_telemetry_destination" {
  endpoint_url = "https://gateway.example.com"
  workspaces   = { all = {} }
  traces       = { endpoint_url = "https://gateway.example.com/otlp" }
}
```